**GitHub Enterprise Server as a marketplace host**

GitHub Enterprise Server (GHES) can host a Claude Code plugin marketplace, provided users have git access to the GHES host from their own machines. Claude Code performs the clone by running `git` locally, without prompts and with the credentials already present. Operators should send users the full repository URL for `/plugin marketplace add`, because `owner/repo` shorthand always refers to github.com.